**Editing latency findings for a Claude API application: four sentences, before and after**

The drafts below come from a report on a help-desk product that uses the Claude API for live ticket replies and for a nightly tagging job. No candidate change had been timed yet.

**Before:** "Average latency across all Claude API traffic is acceptable."
**After:** "Live replies and nightly tagging are profiled, ranked and reported separately below."
One blended number over two kinds of traffic misleads. An application with only one kind of traffic needs no such split.

**Before:** "Time is lost in several places."
**After:** "For live replies, the largest term is time between calls: the agent loop runs independent read-only lookups one after another."
The latency equation breaks a task's wait into terms. An investigation is finished when it names the largest of them and shows the evidence, which here is the loop code.

**Before:** "Running the lookups concurrently saves four seconds."
**After:** "Running the lookups concurrently: largest. Trimming unused input: small. Both are untimed estimates."
Seconds belong only to changes that were timed. Until then the scale is largest / medium / small, so that a reader cannot mistake a judgement for a measurement.

**Before:** "These changes will also fix the occasional very slow ticket."
**After:** "We have not yet established why the slowest tickets are slow. That comes first, before choosing a change for them."
The typical wait and the slow tail (the small share of tasks that take far longer than the rest) respond to different levers, meaning different kinds of change. A fix aimed at the ordinary ticket cannot be assumed to reach the outliers.